Anthropic's Education Report "How people check Claude's work" recorded 18 meaningful accounts, across interviews with 129 Claude Academy participants, of missing an error that Claude had made. Half of the people who told such a story said it changed how they work today. They did not respond by checking harder or by becoming experts in a new field overnight. They restructured their workflows and refined their discernment toolkit, the set of practices they use to validate Claude's output.